# Code review: a TypeScript script that dispatches a skill

This change runs a skill, meaning a `SKILL.md` file of instructions stored under `.claude/skills/security-check/`, through the Claude Agent SDK for TypeScript.

```typescript
import { query } from "@anthropic-ai/claude-agent-sdk";

for await (const message of query({
  prompt: "/security-check",
  options: {
    maxTurns: 10,
    settingSources: [],
    skills: "all",
    // Limit Claude to these three tools
    allowedTools: ["Read", "Grep", "Glob"]
  }
})) {
  if (message.type === "result" && message.subtype === "success") {
    console.log(message.result);
  }
}
```

**Approved: the dispatch loop.** Sending `/security-check` as the prompt runs the skill directly, and reading `message.result` only when the type is `result` and the subtype is `success` is the right way to collect its output.

**Blocking: `settingSources: []`.** Skill discovery depends on the `user` and `project` setting sources. An explicit empty list drops both, so no skills load. The `skills: "all"` line does not help, because it lets Claude invoke every discovered skill and here none are discovered. Use `["user", "project"]`.

**Blocking: the comment above `allowedTools`.** It describes something that the option doesn't do. A skill runs with whatever tools the session has. The list pre-approves the tools that it names, so Claude can use them without stopping for approval, and it places no restriction on the rest. The values themselves suit a skill that inspects files, so keep them and correct the comment.

**Suggested options:**

```typescript
options: {
  maxTurns: 10,
  settingSources: ["user", "project"],
  skills: "all",
  // Pre-approved, so file inspection does not stop for approval
  allowedTools: ["Read", "Grep", "Glob"]
}
```

If this gets ported to Python, the matching configuration is `ClaudeAgentOptions(setting_sources=["user", "project"], skills="all", allowed_tools=["Read", "Grep", "Glob"])`.